**Q: I set a deny rule `Write(docs/**)` in Claude Code, assuming it would guard that folder. Why am I told it "is not matched by file permission checks"?**

That rule is never consulted. Claude Code checks file permissions against `Edit` and `Read` rules only, so a path rule naming `Write`, `NotebookEdit`, `MultiEdit`, or `Glob` plays no part in the check. Claude Code warns when it finds one in a settings file, in managed settings, or in a `--allowedTools`, `--disallowedTools`, or `--settings` flag value. It keeps the rule and changes nothing else, so the fix is yours: write `Edit(docs/**)` instead.

Two cases raise no warning: a `Glob` rule in `--allowedTools`, and a bare tool name such as `Write`, which is matched at the tool level. Versions before v2.1.210 accepted these path rules silently.